Translators using a comic-book localization app see "Something went wrong" whenever a job fails to start. The developer wants messages that tell them what to fix.

The app starts each job by creating a Claude Managed Agents session with `initial_events`, the list of events sent at creation. These rejections can be mapped to advice:

| Cause | Status |
|---|---|
| Request body over 32 MB | 413 |
| More than one `user.define_outcome` event | 400 |
| A `user.define_outcome` without a `rubric` | 400 |
| More than 100 file-sourced `document` content blocks | 400 |

A 413 can be shown as "this request is too large." A 400 has several possible causes, so the app should check its own payload for each one. The document limit is counted across the whole list: 120 file-sourced page scans divided between two messages still exceed it.